For a retrieval-augmented generation (RAG) system that supplies Claude with earnings reports or contracts, Voyage AI by MongoDB lists two domain-specific text embedding models in its previous generation. Each outputs a single embedding dimension, 1024, with no smaller or larger option. Finance retrieval and RAG is covered by `voyage-finance-2`, with a 32,000-token context length. Legal retrieval and RAG is covered by `voyage-law-2`, whose context length is shorter at 16,000 tokens.